**For a no-drawing job, what changes on the estimator's own sheet? Does the skill still work out the hours properly?**

In the Claude for Manufacturing plugin's quote-build skill, a line priced from text specifications without a drawing is called path A. The change is a warning placed as the first line inside the internal sheet's delimiters:

```
ROM — rough order of magnitude. Path A: text specs, no drawing. Not a firm quote and not releasable as one.
```

The hours are handled normally. The hours ladder, which picks the best available source for each operation and shows the others as cross-checks, runs as usual, and every hour carries the label it would have on any other line.